At a research lab, Ingrid's gateway key lives in a vault. Before each Claude Code session in Zsh, she runs the vault command, copies the result, and exports it by hand.

Claude Code can run that command for her through `apiKeyHelper`, a settings key naming a command that fetches the credential for an LLM gateway, the proxy her lab runs between Claude Code and the model provider. On Bash or Zsh, she first writes a script that prints only the key:

```bash
#!/bin/bash
vault kv get -field=api_key secret/llm-gateway/claude-code
```

She saves it as `~/bin/get-gateway-key.sh` and makes it executable. Then she references its path in `~/.claude/settings.json`:

```json
{
  "apiKeyHelper": "~/bin/get-gateway-key.sh"
}
```

From then on Claude Code gets the credential from the script instead of from a static environment variable.